**What changes in a cURL URL between endpoint types**

Two pieces of a cURL request URL depend on the endpoint type when calling Claude Models on Google Cloud (Google managed): the host and the `locations` segment. SDK users make the same choice differently, by passing a region value as they create the client. Either way there are three options on Agent Platform. A value of `"global"` means the global type, `"us"` or `"eu"` means multi-region, and a named region such as `"us-east5"` means regional.